**`api.githubcopilot.com` and the Git host setting (self-hosted Managed Agents)**

`api.githubcopilot.com` is a host that the example agent in the hosted Accessing GitHub guide needs on the allowlist for MCP servers when it runs on a self-hosted Claude Managed Agents server. That entry is an addition to the general requirement for Git work. For an agent to work in a Git repository, you allow the Git host in the self-hosted server's settings.